Language-specific rules, supply-chain checks, and policy enforcement have their own place in a layered setup built around Claude Code's security tools. That work happens in CI, and it belongs to the team's existing static analysis and dependency scanners. After adopting the Claude Security plugin for deep multi-agent scans, a team keeps those scanners running, since their deterministic checks and the plugin's reasoning about code complement each other.